Under **Channel only**, a value of Claude Tag's **How should Claude work in channels with guests** setting, Claude's memory shrinks to the Slack channel's own notes for as long as a guest is present. Workspace notes can't be read or saved during that time. The channel's notes stay editable: Claude can read, repeat, or change them at the request of anyone it answers, and that includes guests. Treat those notes as visible to guests. **Channel only** applies where the **New** Claude Tag version answers.